**On my iPhone I can't find an "Interactive tools" heading for my connector. Does that mean I can't turn off its in-chat app from the Claude mobile app?**

You can turn it off there. Claude for iOS and Claude for Android list a connector's tools without an **Interactive tools** group, but every tool still has the **Blocked** choice.

Because the mobile list doesn't group them, first note the interactive tools' names in claude.ai on the web, where they appear under **Tool permissions** in **Interactive tools**. Then, on your phone, select **+** in the message box, select **Connectors**, select the connector to see its tools, and choose **Blocked** for each tool you noted. Claude can't use a blocked tool at all, though the connector's other tools keep working.